A data engineer lets Claude work through a cleanup job without approving each step, but the actions keep showing as `Blocked`, followed by a notice about a safety check. She forwards a screenshot to the administrator who runs Claude Desktop on third-party (3P) with the company's LLM gateway.

The notice reads either `Auto mode’s safety check was unavailable` or `Auto mode is unavailable`. Both mean that the session can't read the verdicts of the provider's Auto mode review. The administrator should open the diagnostic report, go to the Auto mode check results, and follow the guidance for the `server_unrecognized_result` row. One variation points elsewhere: if Code shows `Connection problem` cards instead, or a task first shows `API Error: Connection lost mid-response`, the responses are ending before the verdicts arrive, which is a streaming and timeouts matter.